A podcast outlining app, written in Python, cancels and resends any streamed request that produces no visible text for a few seconds. Since it moved to Claude Opus 5.6 with `thinking={"type": "adaptive", "display": "summarized"}`, that watchdog fires constantly, and finished outlines rarely arrive.

The silence is expected. On Claude Opus 5.6 and Claude Sonnet 5.6, the Messages API sends the reasoning summary only after the reasoning has ended. Any `thinking_delta` events (the stream events that carry thinking text) that arrive during the wait hold an empty `thinking` string. Timing depends on the model: for some models, the summary streams while Claude thinks.

For these two models, the app should stop treating "no text yet" as a failure. It can show a "working on it" indicator, ignore the empty deltas, and render the summary once non-empty `thinking_delta` text appears.